**Advisor ranking in Claude Code**

The advisor ranking is the capability order that Claude Code applies when pairing a main model with an advisor, a second model Claude consults during a task. An advisor must rank at or above the session's main model. Main models run from lowest to highest as follows:

1. Haiku 4.5
2. Sonnet 4.6
3. Opus 4.6
4. Sonnet 5 or Haiku 5.5
5. Opus 4.7 or Opus 4.8
6. Sonnet 5.5
7. Sonnet 5.6
8. Opus 5 or later
9. Fable 5
10. Fable 5.1
11. Fable 5.2

The advisor tool is deprecated.